Tomás, a student starting a campus furniture marketplace, keeps a tight budget. He plans long sessions in which Claude builds his app on Bubble, and he wants to know which allowance that work will draw down and whether he has to pay to begin.

Bubble's listing in the Claude marketplace addresses both points. Building a Bubble app through Claude does not use Bubble AI credits. The condition is on the Claude side: the usage limits of the user's Claude plan may apply. For Tomás, the limits to keep in mind during long sessions are those of his Claude plan, while his Bubble AI credits are not spent by this work. The listing also says that getting started is free. The building itself happens through the Bubble MCP, a connection between Claude and Bubble that is in beta.